An engineering manager taking over a platform group asks where on-call decisions get written down, and how they change later. In the fictional run1-webshop example of anthropics/oncall-kit, the answer is one file, `ONCALL.md`, the standing on-call policy. It was filled in at the Interview gate, the setup phase where paging thresholds are set and routing conflicts resolved, dated 2026-06-02 in the example. It has been amended by pull request since, as with the weather opt-in on 2026-07-06.

The manager can use its headings as a checklist: what the policy covers, incident records, incident lifecycle, paging policy, severity norms, deploy windows, routing tree, alert-rule proposals, the read-only guarantee, status on demand with the weather report, and handoff and sitreps (situation reports).